**Q: My understanding is that launching isn't enough to finish the MVP stage, and that you need signs like users coming back or paying. Is that how Anthropic's Founder's Playbook sees it?**

Yes. In "The Founder's Playbook: Building an AI-Native Startup," Anthropic sets the exit condition for the MVP (minimum viable product) stage as genuine evidence of product-market fit. The guide defines that as proof that a specific, identifiable group of users has found the product valuable enough to act on it in one of three ways. They return to it, which is retention. They pay for it, which is revenue. Or they tell others about it, which is referral.